`cache_read_input_tokens` settles a question that cannot be answered in advance on the Claude API: does a `max_tokens: 0` prompt cache pre-warm help requests that use extended thinking? Such requests set `thinking.type: "enabled"`, supported only on Claude 4.6 and earlier models and Claude Mythos Preview, and the pre-warm is not allowed to send that setting. The value to inspect belongs to the first real request after the warm-up, and it shows whether that request read from the cache.